`dropThread` removes a subagent thread's pending tool calls in the TypeScript reference custom tool loop for Claude Managed Agents (beta). It exists because, when the server closes a subagent's call, the session stream can show only the thread's status. It runs on `session.thread_status_terminated`, and on `session.thread_status_idle` unless `stop_reason.type` is `requires_action`.

```typescript
function dropThread(threadId: string) {
  for (const call of calls.values()) {
    if (call.session_thread_id === threadId) calls.delete(call.id);
  }
}
```